An HTTP 403 status alone does not distinguish the four specific errors that can occur when listing a Claude Tag Bundle's allowed and blocked hosts, because all four share that status. The value in `error.details.error_code` tells them apart: `organization_level_scoped_api_key_required`, `compliance_configuration_restricted`, `claude_tag_writes_not_enabled` or `api_key_scope_missing`. These codes apply to the Claude API's beta List Bundle Domains endpoint, in addition to the general HTTP errors that any method can return.